Tom is an Admin of his hospital's Claude Enterprise organization. The chief medical officer has asked him to get Claude ready for patient data this week, and he plans to accept the agreement himself.

He can't. Only the Primary Owner of the organization can accept the Business Associate Agreement (BAA) and enable HIPAA. Other Owners and Admins can't complete the flow on the organization's behalf, so passing the task to a colleague with the Owner role wouldn't work either. Tom should ask the Primary Owner to sign in and complete enablement under Organization settings > Data and privacy > HIPAA Compliance. The Primary Owner must review the BAA and the Implementation Guide before accepting, because the change can't be reversed from organization settings afterward.